The Anthropic-schema group of client tools in the Claude API includes `bash`, `text_editor`, `computer` and `browser`, which cover standard development operations: shell commands, file editing, desktop control and browser control. Their schemas are trained-in, meaning Claude has been optimized on those exact tool signatures, so it calls them reliably. Anthropic supplies the schema only. When a `tool_use` block arrives for one of these tools, the developer's application performs the operation and replies with a `tool_result` block.